**Call spans overlapping model requests: a bug?**

*Hi all! Something odd in my traces. I use async tools in a Claude Managed Agents session (the beta), and a tool call's OpenTelemetry span runs across the same stretch of time as a model request. I always pictured these strictly taking turns: request, tool, request. Are my timestamps broken?*

The overlap alone is no sign of a fault. In a session with async tools, the span of a call that the API runs can overlap model requests, so a strictly alternating picture doesn't fit these traces. That call span is still a child of the turn span in which the call runs.

If your analysis adds call time to model request time, overlapping periods get counted twice, so account for that when you compute elapsed time.